**Reviewing what a Java app actually streamed to users**

A fantasy worldbuilding app written in Java streams character backstories from Claude. Its developer wants to read the generated text later, next to each request's timing, and has been copying it into a separate log file.

The Anthropic SDK's OpenTelemetry spans can hold it. By default they record `metadata_only`. Content mode adds prompts and responses and is switched on with `traces.contentMode` in Java or with `ANTHROPIC_OPEN_TELEMETRY_TRACES_CONTENT_MODE=content`.

Streams carry one more condition. Even in content mode, a stream's span includes the model response only if the stream is read through the right method:

- Java: `messages().createStreaming()`
- Go: `Messages.NewStreaming()`
- C#: `Messages.CreateStreaming()`
- PHP: `messages->createStream()`
- Rust: `create_stream(params).accumulate()`
- Otherwise: `messages.stream()`

A stream read any other way produces a span without the response.